**What a file frame verdict does and what it can miss**

File frames reach an AI security server when file checks are on in Inference hooks, which only Claude Enterprise organizations can use. The server answers them with the ordinary verdict body. `allow` lets the file proceed. `deny` refuses that upload, so Anthropic neither stores the file nor hands that copy to Claude. Two caveats apply. Text that the app reads itself and sends along with the message might not be stopped by the deny, and, unlike on other frames, the `deny_reason` might never reach the member.